Keep the sign-in and the program in the same environment when developing against the Claude API on Windows. A sign-in made with `ant auth login` inside Windows Subsystem for Linux (WSL) is meant to be paired with code that also runs in WSL, where the code can find it. To get the `ant` CLI into WSL in the first place, run `curl -fsSL https://platform.claude.com/install/ant.sh | sh` there.